**A connection vanished right after a refresh**

*We archived our previous default workspace mid-migration, got `invalid_grant` for a while, then picked a new workspace. The next refresh ended a customer's connection. Bug?*

That's the expected behavior in Linked billing (beta), the Claude Platform feature that bills usage to your customer's own Claude organization. When the app's earlier default workspace, where customer-token requests run, is archived too soon, customers who have a refresh token go through two phases. Until a new default workspace is chosen, their refreshes get `invalid_grant`. After one is chosen, a refresh ends the connection.

Stop refreshing that workspace's customers right now, including any scheduled jobs. With the new default workspace chosen, link again each customer who had a refresh token.